**Installation identifier or IdP subject in Claude Code events**

When a Claude Code session signs in to a Claude apps gateway using `/login`, the subject from the identity provider (IdP), as found in the gateway-issued token, is recorded in the session's OpenTelemetry data. Sessions that don't sign in that way record an identifier scoped to the installation in the same place. The attribute that carries either value is `user.id`.